Claude Models on Google Cloud (Google managed) supports the Messages API, the interface for prompting Claude models directly, and all models are available through it. Its counterpart, Claude Models on Google Cloud (Anthropic managed), has the same status and the same model coverage. These are the two forms in which the Google Cloud offering comes, and each is counted separately among the seven platforms that support the Messages API.